**If our file scanner falls over, only upload checks are affected, right? I assumed Inference hooks tracks failures separately for each kind of check.**

That assumption is wrong. Inference hooks, a Claude Enterprise feature, send your AI security server three kinds of request, called frames: prompt, tool call, and file. All three feed a single circuit breaker, the mechanism that stops enforcement after sustained webhook failures. A failure on any frame type counts toward tripping it.

A broken file path can therefore take everything down. Enough failed file frames will halt all checks, including those on prompts and tool calls, and your organization's failure handling setting then applies to every request.

The test prompt sent by **Test connection** is excluded and doesn't count toward the breaker.